**Claude Cookbook advisor example: recorded usage**

The Claude Cookbook advisor example for Claude Managed Agents (beta), published July 23, 2026, had an agent design a refunds API while a more capable advisor model was available for consultation. The run made one consultation, and its thread reported the model `claude-opus-5`. That thread used 603 input tokens and 2,468 output tokens and cost $0.07. The whole session, advisor included, came to 15,553 input tokens and 8,491 output tokens at a cost of $0.21.